In a trivia-night app, the host sometimes presses "give a hint," which should shape Claude's next turn and nothing more. The developer's workaround adds a hint instruction and then a second instruction telling Claude to disregard the first, which clutters the chat.

The Claude API offers turn-scoped system messages for an instruction tied to a turn. They have their own beta header, so the developer has to send that header to use them. Turn-scoped messages are documented together with mid-conversation system messages, the feature for appending a system message partway through a conversation on models that accept it, at `https://platform.claude.com/docs/en/build-with-claude/mid-conversation-system-messages.md`.

If the trivia app caches its question bank, the developer should also read that page's description of the effect on the prompt cache, and confirm there that the chosen model accepts these messages.